**Q: Bracketed tags after each cite in my `/demand-draft` letter. Meaning?**

They record where each citation came from. The `/demand-draft` skill in Anthropic's litigation-legal plugin calls for a tag on every citation in the draft demand letter:

- `[Westlaw]`, `[CourtListener]`, `[Trellis]`, `[Descrybe]` or the specific MCP tool name: retrieved through a legal research connector.
- `[web search — verify]`: surfaced by web search.
- `[model knowledge — verify]`: recalled by the model from training data.
- `[user provided]`: supplied in the intake or in the seed doc, the house letter used as a template.

A tag shows origin only. A human still has to run the citations through a citator before the letter is sent.